Cardboard, the AI video editor offered as a plugin in the Claude marketplace, lists three ways of handling long footage. According to its listing, it can cut a long video down to its best moments. It can also turn that video into a vertical Reel, Short or TikTok, and it can pull highlights from hours of footage.